An IT administrator is writing an internal tool that should read how indicators are configured in his company's Zoom IQ account settings. He wants the permission in the Zoom IQ group that names this call.

The classic OAuth scopes reference in the Zoom plugin for Claude, a partner-built plugin in Anthropic's anthropics/knowledge-work-plugins repository, lists `iq_account:read:admin` under Zoom IQ. An OAuth scope such as this is a named permission that an app requests, and its description reads "View all account settings information". Despite the broad wording, the reference associates it with one API in two versions: Get indicators settings and Get indicators settings [Deprecated]. For his tool, the entry without the [Deprecated] tag is the current version of the call.